Before a telecom team drops the workspace for a completed tower rollout, it wants to keep the useful notes. Its backup script downloads the uploaded files and stops there. The workspace is a Claude Enterprise project in the new projects experience, which holds remote sessions instead of chats.

Uploads are one of three things to export before calling the Compliance API's Delete project endpoint:

- The project's sessions.
- The project's attachments.
- The chats of the project's owner, since the delete can affect chats in any project or none.

To find the owner's chats, call List chats with the owner's ID and no `project_ids[]` filter: `GET /v1/compliance/apps/chats?user_ids[]={user_id}`.

The session export has a gap. The session list can leave out some older sessions, and the delete can still remove them. Every successful delete is permanent, with no recovery window, so the export has to finish first.